# Upgrade checklist: moving to Claude Code 2.1.347

Work through these items when you update Anthropic's Claude Code to 2.1.347. Steps 1 to 4 cover changes that Anthropic marked as breaking. Step 5 is an ordinary change that can alter what a skill or command does.

1. **Check whether `CLAUDE_CONFIG_DIR` is set.** With that variable set, instructions in `~/.claude` stop loading. To keep them, add this line to the `CLAUDE.md` in the directory the variable names, and link that directory's `rules` to `~/.claude/rules`:

   ```
   @~/.claude/CLAUDE.md
   ```

2. **Inspect your trusted certificates.** TLS now refuses a trusted root or intermediate certificate that isn't marked as a certificate authority, or that is limited to another use. Reissue any such certificate and remove the old copies.

3. **Look for commands run through `xargs`.** A Bash allow rule such as `Bash(rm *)` or `Bash(sed *)` has stopped covering its command when `xargs` is what runs it. Expect to be asked, or expect a refusal in `claude -p`.

4. **Review Agent SDK apps and Claude Code GitHub Actions.** In these, read-only Bash commands with shell syntax such as `$` or brackets now require either the app's permission or a `Bash` allow rule.

5. **Search skills and commands for text like `ID$1`.** A `$N` (a dollar sign followed by a number) that is written after one or two capital letters now stays exactly as written. Where you wanted the argument filled in, use `$ARGUMENTS[1]` instead.